**Coordinate scaling in Claude's computer use tool**

Coordinate scaling converts the click positions that Claude returns through the computer use tool into positions on your real display. Claude's coordinates are in the pixel space of the screenshots your application sends back. When screenshot and screen differ in size, multiply each coordinate by the ratio of screen size to screenshot size before clicking. Skipping this step is the likely cause of clicks that are consistently offset in one direction. On macOS Retina displays, also account for the 2x device pixel ratio. In this Python handler, `scale` is the factor used to shrink the screenshot:

```python
def execute_click(x, y):
    screen_x = x / scale
    screen_y = y / scale
    perform_click(screen_x, screen_y)
```